**What did Super Teacher say comes next with Anthropic?**

When Anthropic published its case study on Super Teacher, the tutoring company was collaborating with Anthropic to transform how AI serves education. Founder Tim Novikoff described what he hoped would come of it: "We're looking forward to working with Anthropic to build an AI tutor that will fulfill the true promise of this technology—not just generating headlines, but delivering meaningful educational experiences that help every child succeed." His statement expresses an aim for future work on an AI tutor and does not report a finished result.